An enterprise architect at a regional bank has a prototype AI agent that writes sensible text but cannot touch anything outside its chat window. To be useful it must reach the bank's applications, tools and stored data, and he is looking for an open way to make those connections.

Model Context Protocol (MCP) is an open framework developed by Anthropic. It enables financial agents to connect and interact with external tools, applications and data sources. Anthropic's financial services guide to building autonomous AI agents lists MCP among the technologies that support agentic development on AWS, with the role of providing agents with secure access to relevant data and tools. Agents connect through MCP servers: the guide's examples include a FactSet MCP server for market information and enterprise MCP servers for internal data warehouses.